**`GetStatementResultV2`**

`GetStatementResultV2` is the Amazon Redshift Data API action required for statements submitted with `ResultFormat: "CSV"`; `ResultFormat` is otherwise `JSON` by default. It takes the same request as `GetStatementResult`, `{"Id": "...", "NextToken": "..."}`. According to the redshift-api skill in Anthropic's claude-tag-plugins repository, the response has a top-level `"ResultFormat": "CSV"`, and its `Records` is an array of chunks of about 1 MB each, up to 15 MB per page, with `NextToken` paging the rest. A chunk has this shape:

```json
{"CSVRecords": "<csv text>"}
```